**No line about `claude-desktop-ssh/settings.json` in `remote-server.log`**

A device's `remote-server.log` on a Linux SSH host that never mentions `claude-desktop-ssh/settings.json` points to an old remote server. It comes from a Claude Desktop version earlier than 6.6395.0 and ignores the file that sets the unattended time limit for Claude Code engines. Updating the device doesn't stop that server by itself: it keeps running until Claude Desktop replaces it at a later connection, or until you end it.